**Why a plugin's tools might be missing in Claude chat**

If a Claude plugin's server-provided tools work in Claude Code, and in a desktop-app Cowork session running on the user's own computer, yet never appear in chat, that pattern matches a local MCP server. Chat doesn't run local servers. To reach users on every surface, developers reference a remote MCP server, which is what most plugins do. One plugin may mix the two types and list several of either.